**Forum answer: choosing a workspace with the `ant` CLI under federation**

*Question:* Our Workload Identity Federation (WIF) rule is enabled for all workspaces in our Anthropic organization. Exchanging our CI JWT for an Anthropic token returns `401 authentication_error`, and the Claude Console's authentication history says `workspace_id_required`. How do I fix it for the `ant` CLI?

*Answer:* That deny reason means the federation rule covers multiple workspaces and your request didn't pick one. A rule enabled for all workspaces, or for more than one, needs the `wrkspc_...` ID that the minted token should be scoped to. Where you put it depends on the caller:

- **`ant` CLI:** set `workspace_id` in a federation profile, then set `ANTHROPIC_PROFILE` to the name of that profile.
- **Anthropic SDK configured by environment:** set `ANTHROPIC_WORKSPACE_ID`.
- **Raw call to `POST /v1/oauth/token`:** include `workspace_id` in the JSON body.

Use the tagged ID itself. Anything that is neither a well-formed `wrkspc_...` ID nor the literal `default` turns your `401` into a `400 invalid_request_error`, whose message names the expected format. `default` works for the Default Workspace but is deprecated, so prefer that workspace's ID.

If you move to an SDK with no active profile, the workspace variable isn't enough on its own. The exchange also takes `ANTHROPIC_FEDERATION_RULE_ID`, `ANTHROPIC_ORGANIZATION_ID`, and one of `ANTHROPIC_IDENTITY_TOKEN_FILE` or `ANTHROPIC_IDENTITY_TOKEN`. Leave any of those unset and the SDK reports missing credentials rather than exchanging.

Should the history later show `match_subject_prefix`, you have a separate problem: the JWT's `sub` claim doesn't satisfy the rule's `subject_prefix`.